The `caller` field confirms whether a tool call on the Claude API was programmatic. Programmatic tool calling lets Claude write code that calls a developer's tools within a code execution container, with no round trip through the model for each call. When debugging such a setup, checking `caller` is the way to verify that a given call came from code execution.